**Why is `input` always `{}` on advisor calls? I wanted my model to send a specific question as an argument.**

The empty object is by design. In the Claude Messages API advisor tool (beta, header `advisor-tool-2026-03-01`), the executor, meaning the model running your request, emits this block when it wants guidance:

```json
{"type": "server_tool_use", "id": "srvtoolu_abc123", "name": "advisor", "input": {}}
```

That field never carries data, so it is not a channel from executor to advisor. The executor decides only the timing, and the server assembles what the advisor model sees from the transcript. The transcript includes your system prompt, tool definitions, earlier turns and tool results, and the text the executor has written so far in the turn. Don't count on the executor's thinking blocks reaching the advisor.